If a create command in Azure Key Vault produces another version of an old key when you expected a separate key, the cause is a reused name. While setting up a customer-managed encryption key (CMEK) for Claude Platform or Claude Enterprise, avoid this by choosing a value unique within the vault for `<your-key-name>`, the placeholder that follows `--name` in `az keyvault key create`.